**`forceRemoteSettingsRefresh` in Claude Code managed settings**

`forceRemoteSettingsRefresh` enforces fail-closed startup. In a session that fetches server-managed settings, the Claude Code CLI blocks at startup until the settings are freshly fetched and exits if the fetch fails. Sessions that don't fetch server-managed settings start without waiting.

```json
{
  "forceRemoteSettingsRefresh": true
}
```

Confirm first that network policies allow `api.anthropic.com`. If that endpoint is unreachable, the CLI exits at startup and users cannot start Claude Code.